A platform engineer at a logistics firm pastes long-lived secrets into every automated job that calls Claude. His build system already issues each job a signed identity token, and he would like that token to be the proof of who the job is.

A federation rule in the Claude API does this. The object, `BetaFederationRule` with `type: "federation_rule"`, is an authorization rule that binds an external OIDC identity to Anthropic. When a job presents its JWT, the rule's match conditions are evaluated against the verified token, and an OAuth access token is minted for the rule's target. That token is scoped to a single workspace where the rule is enabled. If the rule is enabled for several workspaces, the caller chooses which one at exchange time. He creates the rule with the beta endpoint `POST /v1/organizations/federation_rules`, using an OAuth token with the `org:admin` scope.